"Train your team" is the part of Claude Academy's "Set up and govern Cowork" page that deals with preparing people to use Claude Cowork. It covers four activities. A rollout team can establish a champion program, design an enablement program, share Anthropic courses, and explore AI Fluency behaviors, which are the 4 Ds of Delegation, Description, Discernment, and Diligence.